A developer at a laundromat payments company removed a teammate's access to the security review screen in claude.ai and expected the teammate's reporting job, which calls the Compliance API, to stop receiving results. The job kept working.

This is expected. A member's role determines whether that member can see the Security posture page, attest on it, or turn it off and on. When the Compliance API answers a call, it does not check any member's access to the page. Changing **Can view** or **Can manage** in a custom role therefore neither blocks the job nor is needed to run it.

The page's on or off state does reach the API. Once an Owner, a Primary owner, or a member whose custom role has **Owner access** turns the page off, the Compliance API's Security posture endpoint returns 404 for the organization until the page is turned on.